**Reply to a helpdesk ticket: "I detached our Bundle and four things look wrong"**

Hi Dana,

All four observations match how the Claude Tag API works (it's a beta, open to Claude Enterprise organizations only). Some background first: attaching a Bundle to a Slack channel or Slack workspace is recorded as a Bundle target, one target for each pairing of Bundle and place.

*"The channel's settings are the same after the detach."* That's expected. Detaching leaves a channel's or workspace's settings untouched, and so does attaching. If you were hoping to see the Bundle's instructions vanish from the settings, they were never there. Bundle instructions don't show up in channel or workspace settings, including when you read what applies in a channel.

*"My second detach came back `404`."* A repeated detach returns `404`. Attach treats repeats differently: a Bundle can be attached to a channel or workspace only once, so a second attach answers `200` and hands back the target that already exists. If you reattach this Bundle to this channel, its target ID will be the one it had before.

*"The same script got `400` on the incident channel."* Check whether an on-call setup manages that channel. Attach and detach both return `400` for a channel or workspace under an on-call setup, and also whenever the Bundle in the request is the on-call Bundle.

*"I edited the Bundle's instructions, and the session in our other channel hasn't picked them up."* A session that is already running holds on to the instructions it began with, so your edit doesn't reach it.

Best,
Platform tooling